**Reaching third-party tools with no schema to write**

A developer building an agent on the Claude Platform may want Claude to use a tool that a third party provides, without writing the schema for that tool. The mechanism for this is an MCP server. It differs from Anthropic's built-in tools (web search, code execution, web fetch), which run on Anthropic's infrastructure: an MCP server links Claude to third-party tools instead.